A graduate student on a tight budget notices that Claude can now suggest shopping, booking and ticketing apps. Having seen promoted results elsewhere, he asks himself whether a company paid to be the one recommended.

Anthropic's position, stated in its April 23, 2026 announcement of new connectors for everyday life, is that no one has. Connectors are links that give Claude access to a service on the user's behalf. Anthropic wrote: "Claude is ad-free and will stay that way. There are no paid placements or sponsored answers in conversations with Claude." It added that when two connectors could help, the user sees both, ranked by what is most useful to that user. By Anthropic's account, then, an app that Claude suggests to the student has not bought its place in the conversation.